`"type": "document"` marks the Claude Messages API content block used for a PDF or text document uploaded through the Files API. Its `source` has type `file` and carries the upload's ID. Two further keys are optional: `title`, and `citations`, which enables citations. In Python (Anthropic SDK 0.124.0 or later):

```python
import anthropic
from pathlib import Path

client = anthropic.Anthropic()
uploaded = client.files.upload(file=Path("report.pdf"))
block = {
    "type": "document",
    "source": {"type": "file", "file_id": uploaded.id},
    "title": "Q4 Report",
    "citations": {"enabled": True},
}
```